Does a file's content stay local when an agent reads it with a file tool in your own sandbox? What the tool returns becomes a tool result, and tool results belong to the conversation. In self-hosted Claude Managed Agents, each model call from your server carries the conversation up to that point, with tool inputs and tool results included. The recipient is your inference provider, the destination you configure for model calls, which defaults to the Claude API.